# Troubleshooting: programmatic access for an MCP tunnel outside the default workspace

**Situation.** You created an MCP tunnel on Claude Platform (research preview) with programmatic access, the mode in which the tunnel stack in your network uses Workload Identity Federation to call the Tunnels API. The stack cannot get authorized for the tunnel. Work through these checks.

**Confirm which workspace owns the tunnel.** A tunnel belongs to the workspace that was selected in the Claude Console's sidebar picker when it was created. If that was anything other than the organization's default workspace, the next two checks apply.

**Check the service account's membership.** The Tunnels API bases its authorization on the workspaces that the federation rule's service account belongs to. Add that service account to the tunnel's workspace if it is missing.

**Check that the deployment passes the workspace ID.** The setting depends on the deploy tool:

| Tool | Setting |
| --- | --- |
| Helm | `api.wif.workspaceId` |
| Docker Compose | `ANTHROPIC_WORKSPACE_ID` |

**Verify the issuer and the scope.** The identity provider behind your stack's tokens (a Kubernetes cluster, AWS IAM, Google Cloud or GitHub Actions, for instance) must appear as a registered OIDC issuer on the **Issuers** tab of the Workload identity page. The federation rule must have the `workspace:manage_tunnels` scope. During tunnel creation, the **Federation rule** picker offers existing rules and a **Create federation rule** button.

**Recheck the identifiers.** Programmatic access needs the federation rule ID (`fdrl_...`) and the organization ID. The tunnel does not store the rule, which lives at the organization level. Look it up on the **Rules** tab at `platform.claude.com/keys/workload-identity?tab=rules`. The organization ID is a UUID displayed at `platform.claude.com/settings/organization`.